If the source material for a report or spreadsheet already sits in a Claude project, Claude can draw on it when it builds the new file. Project files stay in Claude's context and are also reachable from the sandboxed environment in which Claude executes code, which allows reference and workflow integration across them. This project files integration is part of code execution and file creation, available to Free, Pro, Max, Ultra, Team and Enterprise users on the web, Claude Desktop and Claude Mobile.